Not everything on the Claude API waits for the standard API before developers can try it. Self-hosted workers for Claude Managed Agents illustrate this: they are still in beta, yet they can be deployed today with `managed-agents-2026-04-01`. That value belongs to a general mechanism for reaching experimental features and new model capabilities ahead of their inclusion in the standard API, and the mechanism is called a beta header.